**Troubleshooting: paths and content in a Claude Managed Agents memory store**

These entries cover memory stores, the persistent file containers in the Claude Managed Agents public beta (the API may change before general availability), used from the Python SDK.

**You do not know where the store sits in the agent's environment.** Read it from the session. The object returned by `client.beta.sessions.create(...)` lists attached resources, and memory store entries expose the location:

```python
for resource in session.resources:
    if resource.type == "memory_store":
        print(resource.mount_path)
```

**You are treating the mount path as the notes file.** The mount path is a directory, and memories are files inside it. In the Claude Cookbook example of April 24, 2026 (default model `claude-sonnet-4-6`), the notes were saved to `/mnt/memory/shopper-preferences/preferences.md`, and the agent later found them by running `ls /mnt/memory/shopper-preferences/`.

**Your code looks for `/mnt/memory/...` in the API listing and matches nothing.** The same file had a shorter name on the API side of that example. The listing reported its path as `/preferences.md`, with the `/mnt/memory/shopper-preferences` prefix removed. Compare against the short form when filtering on `memory.path`.

**You listed the store and need the text of the files.** Pass `view="full"`, the argument that includes file content in the response:

```python
page = client.beta.memory_stores.memories.list(store.id, view="full")
```

A useful check is to hold both views of one file side by side: the agent's tool calls refer to the mount directory plus the filename, while the application saw only the part after the mount directory.